**Logging files after Claude Code changes them**

Suppose a mod should note every `.mdx` file Claude edits or writes, but only when the change actually went through. The hook must wait for the tool, skip results that carry `deny` or `isError` (refused or failed calls), write its log line, and hand back the result it received. In a `tool.call` hook, waiting for the tool is done with `await next(e)`. Other file types produce no log line.

```javascript
on('tool.call', { tool: ['Edit', 'Write'] }, async ($, e, next) => {
  const result = await next(e) // permission check, then the tool
  const changed = !result.deny && !result.isError
  if (changed && e.file_path.endsWith('.mdx')) $.ui.log('Claude changed ' + e.file_path)
  return result
})
```